A portfolio strategist spends part of every morning exporting figures from LSEG and S&P Global, saving them as files, and pasting them into a Claude conversation. He would like that data to reach Claude without the detour.

Anthropic's financial services plugin repository, the public GitHub repository that is added to Claude as the Financial Services marketplace, includes partner-built plugins from both companies. The LSEG and S&P Global plugins bring those providers' financial data and analytics directly into Claude. They sit in the same repository as Anthropic's core plugin and add-ons. Once the marketplace is added, he finds the financial services plugins on the Plugins page and adds the financial analysis core plugin first. He then selects the partner plugin he wants, chooses Add, and connects its connectors when asked if it has any.